**Who hardens a Managed Agents sandbox and sets its egress?**

Whether you or Anthropic must start, stop, harden and network the container where a Claude Managed Agents (beta) session executes its tools depends on the environment's `config.type`. If Anthropic does that work, the type is `"cloud"`. If your own VPC or firewall decides where sandbox traffic can go, and your team is the one dropping capabilities, mounting the root filesystem read-only and avoiding the root user, the type is `"self_hosted"`.